The Tableau plugin for Claude, made by Tableau and listed in the Claude marketplace, includes four data source tools:

- `list-datasources`
- `delete-datasource`
- `query-datasource`
- `get-datasource-metadata`

Each name begins with a different verb: list, delete, query and get. Only the listing tool uses the plural form `datasources`, while the other three use the singular `datasource`. In all four identifiers, "datasource" is written as a single word.